An automated check passed on a scanned grant form, and Wen, a research assistant reading through the demo's instructions, asks whether that is enough to start filling it in.

It isn't, according to FORMS.md in the PDF skill of the research-agent demo in Anthropic's `claude-agent-sdk-demos` repository. The file tells Claude: "CRITICAL: Do not proceed without visually inspecting validation images". These images show each page with red rectangles for entry areas and blue ones for labels. On inspection, red rectangles must cover only input areas and must not contain any text, while blue rectangles should contain label text. Checkboxes have their own criteria: the red rectangle must be centered on the checkbox square, and the blue rectangle should cover the checkbox's text label. This manual inspection is part of Step 3, a required step for forms without fillable fields.